**Reading and cutting a round's patch**

Every round of `/claude-api hillclimb`, the loop that edits a Claude-powered app and re-runs a fixed eval, saves its diff as `vN/change.patch`, where N is the round number. Two sets of headers show what separates a usable patch from an awkward one. The paths are illustrative.

Cut against a scratch copy, the hunks point at a location that is not the developer's source:

```diff
--- a/.claude/hillclimb/tmp/system.md
+++ b/.claude/hillclimb/tmp/system.md
```

Cut against the real path, they apply directly to the repo:

```diff
--- a/prompts/system.md
+++ b/prompts/system.md
```

The second form is the right one, even when the loop works on a temporary copy, in which case the original file is diffed. An artifact that did not exist before is diffed against `/dev/null`.

The patch supports a clean revert, and a snapshot of the whole edited artifact, such as `vN/skill.md`, sits beside it for reading the round on its own. In a report built with the full viewer, clicking a variant row in Summary opens the diff drawer, which renders the patch.

The paths in a patch also affect whether the round can proceed alone. Touching anything listed in `_state.json.harness_paths` makes the next run stop for `--approve-harness`, and the developer must see the diff and give an OK. Separately, setting `approve_each_round` makes every round wait for a yes on its diff and one-line rationale. A no is logged as a reverted round, with the developer's reason written to `change.md`.